**Troubleshooting the RAG Lesson in "Building with the Claude API"**

These entries apply to the Python implementation of retrieval-augmented generation (RAG) in the Claude Academy course "Building with the Claude API", which searches a fictional report using embeddings (text converted to numbers) and a vector store.

**The code can't open the report.** The first step loads the file from a relative path and then splits it into logical sections with the course's `chunk_by_section` function:

```python
with open("./report.md", "r") as f:
    text = f.read()

chunks = chunk_by_section(text)
```

The sample is distributed as report.zip in the lesson's Downloads section. Confirm that you unzipped it and that report.md is in the same folder as your code.

**There is no notebook to download.** This is expected, because the notebooks for this course aren't available on Claude Academy.

**The top result has the smaller score.** The ordering is correct. Scores from this search are cosine distances, and a lower distance means higher similarity. As a reference point, the course's query "What did the software engineering dept do last year?" puts "Section 2: Software Engineering" first at 0.71 and the Methodology section second at 0.72. Reading 0.72 as the better score would reverse the ranking.

**Some questions bring back disappointing chunks.** The cause may be the design itself and not a mistake in your code. The basic five-step implementation handles basic cases well, yet in some scenarios it doesn't behave as expected. Later sections of the course explore improvements that make the system more accurate and robust.